**Q: If the model writes the security fix and all the automated checks pass, can we skip having a person responsible for it?**

No. Anthropic's guide "Using LLMs to secure source code" (May 27, 2026) says that a model can write the patch, but a human still needs to own it. Generated patches can fail in predictable ways: fixing the symptom instead of the root cause, blocking legitimate input, or removing access to a dependent service. Validating each patch as much as possible is meant to make human review take less effort. It lets the dev team focus on nuances that the model might be unaware of, such as incoming changes or code style, with minimal review and updates needed to the patches.